A system message appended after a turn's tool results is how the Claude SDK tool runner (beta) receives new instructions for Claude while its loop is running. The technique has two steps: take over the message history, so that your code manages the conversation rather than the runner, and then add the system message following that turn's tool results. It works only on models that support mid-conversation system messages and tool changes.